Oskar administers Macs for a game studio and would rather click through a form than hand-edit configuration keys. He wants to decide whether staff get asked before Claude Desktop applies sensitive settings from the studio's bootstrap server, the HTTPS endpoint that returns each user's configuration.

The setting he needs is `trustBootstrapDelivery`, which overrides the default consent behavior for bootstrap-delivered values. In Claude Desktop 20.10192.0 or later, the in-app configuration window shows this key as a menu labeled **Trust bootstrap-delivered settings**. It has three options: **Not set**, **Trust**, and **Ask each user**.

Oskar opens the configuration window on version 20.10192.0 or later, picks an option, and exports the profile for deployment. For context, the default depends on how `bootstrapUrl` arrives: values are trusted without prompting under machine-scoped device management, and the dialog is shown when the address comes from a local file or user-scope registry policy.